The treasurer of a community theater and two volunteers need to plan a season budget, with ticket income on one tab, production costs on another and totals that add up across both. None of them enjoys writing formulas. Claude Sheets fits this job. It is one of the new artifact types, or kinds of work product Claude builds with a team, that Anthropic introduced alongside Claude Whiteboards and Claude Data. In Claude Sheets, the team and Claude build spreadsheets together. They can collaboratively organize data, create and edit formulas, and work across multiple tabs. The treasurer and volunteers could sort their income and cost figures with Claude, set up the formulas for the totals, and edit those formulas as the plans for the season change.